Claude does not need to see an entire tool library at the start of a conversation in order to pick the right capability from it. It can describe what it needs in natural language, and the application can use embeddings to find the tools that match that description. The Claude Cookbook recipe "Tool search with embeddings" (November 24, 2025) builds this on the client side, in the developer's own Python code, and calls it semantic tool discovery.